# Migrating traced Claude API calls in Go from raw HTTP to the Anthropic SDK

Suppose a support service written in Go has been building its own HTTP requests to the Claude API and now adopts the Anthropic Go SDK. Its OpenTelemetry traces should stay connected through the change.

## Before: manual injection

A program that uses raw HTTP, or any client other than the SDK, links API spans to its trace by copying the active span's trace context into each request's headers:

```go
propagation.TraceContext{}.Inject(ctx, propagation.HeaderCarrier(req.Header))
```

## After: nesting through `ctx`

With the SDK, the link comes from making the call inside one of the service's own spans. The result has three levels: the application span contains the SDK span, and the SDK span contains the API span. In Go, the context returned when the span starts is the one to pass along:

```go
ctx, span := otel.Tracer("my-service").Start(ctx, "answer_ticket")
defer span.End()

message, err := client.Messages.New(ctx, params, option.WithOpenTelemetryConversationID("conv_42"))
```

Here `client` comes from `anthropic.NewClient()` and `params` holds the message request. The final argument is optional: `option.WithOpenTelemetryConversationID` is a request option that sets the conversation ID for this one call.

## One line to add at startup

The SDK sends the `traceparent` header only if a propagator, the component that writes trace context into headers, has been registered. OpenTelemetry for Go has none by default, so next to the tracer provider registration the service needs `otel.SetTextMapPropagator(propagation.TraceContext{})`. Otherwise the API spans cannot join the trace.